A travel back-office team runs a Claude agent on Amazon Bedrock that rebooks itineraries by clicking through a desktop reservation client. They want to try Claude Opus 5.5 but have not yet rewritten their agent loop, which still declares `computer_20251124`.

That type is a beta version of the computer use tool, which gives Claude screenshots plus mouse and keyboard control. On Amazon Bedrock, five additional models accept it with the `computer-use-2025-11-24` beta header: Claude Fable 5.2, Claude Mythos 5.2, Claude Opus 5.5, Claude Sonnet 5.5 and Claude Haiku 5.5.

The team can therefore point its `computer_20251124` integration at Claude Opus 5.5 on Bedrock and keep sending that beta value with every request. The platform matters: on the Claude API, Claude Opus 5.5 accepts only the `computer_toolset_20260801` toolset and returns a 400 error for earlier versions.